A freight company has a Go route planner and a Java invoicing service, both calling Claude Models on Google Cloud (Anthropic managed), the Anthropic-run Claude API reached through a Google Cloud project. One developer is about to write a token cache in Go, and another is wiring up settings by hand in Java.

These two SDKs differ from the others. In Go, the token provider (the caller-supplied source of access tokens, passed as `TokenSource`) is an `oauth2.TokenSource`. The Go client caches the token until it expires, so the home-made cache is unnecessary.

In Java, `GoogleCloudBackend.fromEnv()` reads Application Default Credentials along with the environment variables for the client's settings:

* Project: `ANTHROPIC_GOOGLE_CLOUD_PROJECT`, then `GOOGLE_CLOUD_PROJECT`
* Workspace: `ANTHROPIC_GOOGLE_CLOUD_WORKSPACE_ID`
* Location: `ANTHROPIC_GOOGLE_CLOUD_LOCATION`
* Base URL: `ANTHROPIC_GOOGLE_CLOUD_BASE_URL`

The invoicing service can set the variables it needs and call that method.